The `latency-optimize` subcommand of `/claude-api` works on shortening the wait in an application that calls the Claude API. It can be typed bare, in which case it reads the code and timing logs and describes two or three fitting changes without making them. Any text after it is treated as the request, for example `/claude-api latency-optimize try caching and a smaller model`. Other accepted requests include "make it faster", a question, a call for options or links only, an unattended search with a budget, and a target like "p90 under 10 s".